**Rubric criteria as yes-or-no claims**

Rubric criteria are the statements that a Claude judge applies when it grades an app's output. Each one works best as a concrete claim that can be checked against the response:

- "the response cites at least one source from the context"
- "the response does not fabricate API parameters"

A vague scale such as "rate helpfulness 1-5" should be avoided. This advice covers a rubric used pointwise, to score a single output, and equally a rubric handed to a pairwise judge that compares two outputs.